**Default TTL of an `ephemeral` cache entry in the Claude API**

The default TTL, or time-to-live, of a Claude API prompt cache entry is 5 minutes. It applies when a content block is marked `"cache_control": {"type": "ephemeral"}` and no `ttl` key is given. Prompt caching is the feature that caches large context to reduce costs, and the TTL is the lifetime of what it caches. A longer lifetime of 1 hour has to be requested explicitly with `"ttl": "1h"`.

```python
system = [{
    "type": "text",
    "text": "You are an expert on this large document...",
    "cache_control": {"type": "ephemeral"}  # default TTL is 5 minutes
}]
```